`report:master` is the Zoom classic OAuth scope for viewing sub accounts' report data. In `classic-scopes.md`, part of the Zoom plugin in Anthropic's knowledge-work-plugins repository, its associated APIs include meeting reports (detail, participant, poll, Q&A, survey and activities) and webinar reports (detail, participant, poll and Q&A). The list also covers daily usage, cloud recording usage, telephone, billing, billing invoice, operation logs, remote support, sign-in/sign-out activity, upcoming events, and active or inactive host reports, plus Get history meeting and webinar list.